A custom search tool is a tool that a developer defines and runs client-side to take over tool discovery in the Claude API. It stands in for the built-in tool search tool, whose two variants match by regex or by BM25 natural language queries. The developer's code picks the relevant tools by any method and answers with `tool_reference` blocks, which are pointers to tools by name. The API expands them into full definitions just as it does for built-in results. It suits methods the variants lack, such as embeddings or semantic search.